**Q: The policy in the claude-quickstarts OpenShell demo lists only `/usr/local/bin/ant` under `binaries`. So the agent's own shell commands can't reach the Anthropic API, right?**

They can. In NVIDIA OpenShell, the `binaries` list matches the program that opens a connection or any of its parent processes. The worker, `ant beta:worker run`, starts the agent's shell, so the shell reaches the same six routes on `api.anthropic.com` as the worker. Listing `/usr/local/bin/ant` does not separate the two.

What limits the Claude Managed Agents agent is the route list. In the demo the agent runs:

```sh
curl -sS https://api.anthropic.com/v1/models
```

The host is allowed, but `/v1/models` is not one of the six routes, so OpenShell answers with a 403.